**Following a code change through Qodo's four Claude-powered products**

Qodo, an Anthropic customer, deploys Claude across the software development lifecycle in four products: Qodo Aware, Qodo Gen, Qodo Merge and Qodo Command. The stages below follow a developer's work through them, with figures from Anthropic's customer story on Qodo.

**Stage 1: learning the codebase.** A developer who meets unfamiliar code can turn to Qodo Aware. It helps teams navigate a codebase they do not know by explaining its complex dependencies, which lets developers contribute immediately.

**Stage 2: writing the change.** During development the relevant product is Qodo Gen, an extension for the IDE (integrated development environment). It generates tests automatically and identifies bugs before code review begins, so edge cases are caught early. The customer story put Qodo Gen at 40,000 monthly active users.

**Stage 3: submitting the change.** A pull request is a proposed change submitted for review before merging, and the story calls this the point where delays often bottleneck releases. Qodo Merge gives instant reviews here. It was reported to process approximately 1 million pull requests per quarter across enterprise customers.

**When a complex bug appears.** Qodo Command, Qodo's agent for the command-line interface (CLI), traces intricate code paths to identify fixes that would take engineers hours to find manually. It reached a top 5 placement on the SWE Bench Verified benchmark. Qodo Command is not confined to debugging, since the story also names it alongside Qodo Gen for planning and code generation.